Tickets are piling up for Owen, an IT administrator at an architecture firm: staff using Cowork in the Claude Desktop app can no longer save files. He wants saves working without dropping `allowManagedPermissionRulesOnly`, the Claude Code key that removed pre-approval for those edits.

Owen adds allow rules for the folders users connect, in the managed source Claude Code selects on those machines. On an MDM-managed fleet, that means the MDM policy rather than a separate managed settings file. The MDM policy takes the same keys as this `managed-settings.json` form:

```json
{
  "allowManagedPermissionRulesOnly": true,
  "permissions": {
    "allow": [
      "Edit(~/CoworkProjects/**)"
    ]
  }
}
```

The rule allows edits under `CoworkProjects` in each user's home directory; Owen replaces the path with his staff's real folders, using the `//` form for absolute paths. After deployment, Claude can save files under that folder in a new Cowork session.